**Who to ask when no CMEK cause matches**

Your Anthropic account team is the contact for a problem with customer-managed encryption keys (CMEK) that no documented cause explains. Before writing to them about a feature that has stopped working, consider that CMEK switches certain features off, and yours may be one of those. Which features are affected is recorded per product, in the Claude Platform list and the Claude Enterprise list.